The Claude Tag API is a group of new endpoints, in beta, for Claude Enterprise organizations. Through them an organization can read the Claude Tag settings on its Slack channels and workspaces and can also change those settings. The calls come from the organization's own systems, so Claude Tag can be managed from code.